**Get Connector (Claude Platform, beta Organization API)**

Get Connector is the endpoint in the Claude Platform's beta Organization API that retrieves a single Connector belonging to the organization. It identifies the Connector by its ID, which goes into the URL path in place of the `{connector_id}` placeholder:

```
GET /v1/organizations/connectors/{connector_id}
```

The method is GET, and the result is one of the organization's Connectors, the one whose ID was given.